Restoring a dropped wireless connection to a physical test device takes a repeat of the connect command, followed by a check of the device list:

```bash
adb connect <ip:connect-port>
adb devices -l
```

Setting up wireless debugging in the first place needs both `adb pair` and, after it, `adb connect`. The partner-built Zoom plugin for Claude gives these ADB instructions in its troubleshooting guide for Zoom Video SDK Flutter apps.